To keep internal registration names from passing to later skills or reaching the business owner, Anthropic's small-business plugin refers to each tool by its product name. Owner-facing text says "Trello," never `small-business:trello`, the form under which Cowork registers the plugin's copy. Likewise, only product names are written to the business context's `Connected tools` line. The requirement is one of the ordered rules in `shared/connector-neutrality.md`.